A QA engineer's project has a short context file for Claude Code. He knows it is missing things, but he does not want an automated review to pad it with whatever it can find. He asks what a review would actually suggest adding.

The claude-md-improver skill, from the CLAUDE.md Management plugin in anthropics/claude-plugins-official, sets a limit in its Targeted Updates phase. For CLAUDE.md, the file that gives Claude Code project context, it tells Claude to "Propose targeted additions only" and to focus on genuinely useful information of five kinds:

- Commands or workflows discovered during analysis
- Gotchas or non-obvious patterns found in code
- Package relationships that weren't clear
- Testing approaches that work
- Configuration quirks

The skill marks these update guidelines as critical. Its instructions place the proposals after the quality report, and Claude is to ask him for confirmation before updating the file.